**What comes back when I create the machine identity for a federated Claude workload? I need to store its ID.**

You get the new service account, and its `id` starts with `svac_`. In Claude Platform's Workload Identity Federation (WIF), a service account is the non-human identity that a federated token acts as. Create it through the Admin API with an `org:admin` OAuth token, giving it a `name` and setting `organization_role` to `developer`. In the Python SDK:

```python
import anthropic

client = anthropic.Anthropic()

service_account = client.organization.service_accounts.create(
    name="inference-worker", organization_role="developer"
)
print(service_account.id)
```

The response includes fields such as these:

```json
{
  "id": "svac_...",
  "name": "inference-worker",
  "organization_role": "developer",
  "created_at": "...",
  "type": "service_account"
}
```